The merchant MCP server in the Managed Agents version of the anthropics/commerce-agents merchant agent is hosted by the business itself and sits in front of its back-office systems. The Anthropic-hosted agent calls it using MCP over HTTPS, with a credential taken from a vault. Every change is staged by the server first, and the server applies a change only once the platform's approval prompt has been answered. What the server returns on each call is all the agent sees of those systems.